Getting every employee onto the same approved Claude workflow does not require each person to upload or set up anything. On Team and Enterprise plans, an organization Owner can roll out packaged task instructions organization-wide and choose whether they start enabled or disabled by default. They then show up in each member's skills list automatically, supporting standardized procedures and best practices. Skills delivered this way are called organization provisioned skills.